Capacity planning at a coworking chain relies on a simple script: list the plugins in the shared collection, subtract from the cap, and report how much room is left. The developer wants to know whether that figure can be trusted.

It can overstate the room. In the Claude Enterprise Plugins API, one marketplace holds at most 1,000 plugins, and that total includes plugins that the API does not list. A count taken from `GET /v1/organizations/plugins` may therefore be lower than the count the limit applies to, and the script should present its result as an upper bound.

Each upload of a plugin or version has ceilings of its own: 5,000 files, and 200 MB in total once uncompressed. Anthropic can raise the 5,000-file limit and the 1,000-plugin limit, so both numbers are best kept in the script's configuration.